**Which agent is asking for a token?**

An online chess school runs a coaching agent and a billing agent on one self-hosted Claude Managed Agents server. Its model gateway takes short-lived tokens, so the server uses the `oauth_exchange` supplier and calls the school's own HTTP callback for a signed assertion. The developer wants the callback to sign differently for each agent and wonders what it can go on.

The server's `POST` request carries this body:

```json
{
  "version": 1,
  "purpose": "inference",
  "session": {
    "id": "sesn_011CZkZAtmR3yMPDzynEDxu7",
    "agent_id": "agent_011CYm1BLqPXpQRk5khsSXrs",
    "environment_id": "env_01595EKxaaTTGwwY3kyXdtbs"
  },
  "principal": {
    "issuer": "https://login.example.com/oauth2/default",
    "subject": "00u1a2b3c4d5e6f7g8h9"
  },
  "request_id": "req_011CSHoEeqs5C35K2UUqR7Fy"
}
```

`session.agent_id` tells the two agents apart, while `session.id` and `session.environment_id` identify the session and its environment. `principal` describes the caller that created the session. The callback should skip over any field it doesn't recognize instead of rejecting the request.